**Are `pause_turn` and `tool_use` two names for the same thing?**

No, though both `stop_reason` values on a Claude API response tell you the work is unfinished. The `stop_reason` field reports why the model stopped generating, and these two call for different next steps.

With `tool_use`, Claude wants to call a tool. Your application executes that tool and then continues the conversation. With `pause_turn`, which appears in agentic flows, the model has paused and can be resumed.

An agent loop should keep going on either value rather than showing the response as final. The value that means Claude finished its response naturally is `end_turn`.